**Anthropic's general-comms.md wants the key point up top and active voice, correct? What other style rules does it set?**

Correct on both counts. `general-comms.md`, part of the internal-comms skill in Anthropic's anthropics/skills GitHub repository, gives Claude five general principles for internal company communications that fall outside 3P updates, newsletters and FAQs. You named two of them: "Put the most important information first" and "Use active voice." The remaining three are "Be clear and concise," "Include relevant links and references," and "Match the company's communication style." In the file's own order, clarity and concision come first, followed by active voice, leading with the most important information, links and references, and finally the company's style.